If an OAuth provider wants the client secret inside the POST body of a refresh call, the `refresh` block of a Claude Managed Agents (beta) `mcp_oauth` vault credential carries this Python fragment:

```python
"token_endpoint_auth": {
    "type": "client_secret_post",
    "client_secret": "abc123...",
},
```

A provider that expects the secret through HTTP Basic authentication needs `client_secret_basic` in its place, and a public client is declared with `none`. The full path of the setting that takes these three values is `refresh.token_endpoint_auth.type`.